**How do I read and change the rate limits of one workspace with the Anthropic Python SDK?**

Both operations are on `client.organization.workspaces.rate_limits`. To read them, call `list(workspace_id, **params)`, which sends GET /v1/organizations/workspaces/{workspace_id}/rate_limits and returns `SyncPageCursor[WorkspaceRateLimit]`. To change one, call `update(rate_limit_id, *, workspace_id, **params)`, which sends POST /v1/organizations/workspaces/{workspace_id}/rate_limits/{rate_limit_id} and returns a `WorkspaceRateLimit`.

```python
# client is an Anthropic Python SDK client; params holds the request parameters
limits = client.organization.workspaces.rate_limits.list(workspace_id)
limit = client.organization.workspaces.rate_limits.update(
    rate_limit_id,
    workspace_id=workspace_id,
    **params,
)
```

Watch the arguments, because they differ between the two methods. `list` takes the workspace ID first, but `update` takes the rate limit ID first and accepts `workspace_id` only as a keyword.